**We keep a sliding window of recent messages and also pin a spec that gets rewritten each turn. Quick patch for preserved thinking on Claude Opus 5.5?**

Not a one-time one. Both are Tier 3, the "recurring" causes in the Claude API preserved-thinking migration workflow. They change content that earlier `thinking` signatures recorded, and they do so on every conversation that reaches them. The tier has four members: rolling truncation (your window), a pinned document rewritten every turn (your spec), tail-kept compaction, and background compaction, in which a second request writes the summary while the session continues and the summary is then swapped in. Measure the drops first, then decide. The workflow's `drop_block_probe.py` records them per turn and per conversation.